**`claude plugin marketplace update` in Claude Code**

`claude plugin marketplace update` refreshes marketplaces from their sources so that Claude Code fetches new plugins and versions. Give it a name to refresh that one marketplace, or omit the name to refresh every marketplace.

```bash
claude plugin marketplace update [name] [options]
```

For a named marketplace the output is `Successfully updated marketplace: your-marketplace`. Without a name, you see a count such as `Successfully updated 2 marketplaces`. In a terminal, success lines from `claude plugin` commands drop `Successfully`; the word stays when stdout or stderr isn't a terminal.